Ingrid's team keeps its firmware in SVN, so she wrote a `WorktreeCreate` hook, which replaces Claude Code's default git logic for creating isolated working copies. Her script placed each checkout inside a tools folder that happens to be a git repository. Claude Code refused them with a message containing `git resolves its working tree to`.

Claude Code checks a directory's git identity before using it as a worktree. A directory without any git metadata, like her SVN checkouts, passes only if no git repository contains it. Nested inside one, it gets resolved by git to that repository's checkout and is rejected.

Ingrid's fix is to have the hook create its directories outside every git repository. A location such as `$HOME/.claude/worktrees/$NAME` qualifies as long as no repository encloses it.